The general rule for context in AI Fluency for Scientists (beta), a Claude Academy course, is to give Claude the least amount it needs to perform the task well. Context means everything Claude reads before replying. The right amount is enough for Claude to judge what is relevant to the work, and not so much that it biases the answer. Finding it requires judgment, and the skill improves over time.